Which levels are worth timing when tuning how many tokens a Claude model spends? Levels that the model does not accept with the request's `thinking` setting are out, so the value that the application's code sends determines the list. Of those that remain, the ones higher than the model's default stay in, even when the goal is lower latency, as do the lower ones. The resulting list is the set of levels for an effort sweep on the Claude API.